**Checking code in the claude-quickstarts Computer-Use Demo**

Running one test in the Computer-Use Demo of the anthropics/claude-quickstarts repository takes a file path and a test name joined by `::`, plus the `-v` flag:

```bash
pytest tests/path_to_test.py::test_name -v
```

The whole test suite runs with plain `pytest`. For the remaining checks, the repository's CLAUDE.md assigns type checking to `pyright`, formatting to `ruff format .` and linting to `ruff check .`.